**OpenTelemetry monitoring for Claude Cowork**

OpenTelemetry (OTel) monitoring for Claude Cowork, available on Team and Enterprise plans, produces a real-time stream of structured Cowork events. Security and operations teams route that stream into the SIEM (security information and event management) and observability tools they already run. It suits four kinds of work: security monitoring and incident investigation, tracking tool and file access patterns across an organization, analyzing cost and performance, and building dashboards and alerts inside an existing pipeline.